**When a hook breaks while a session asks about a call**

A faulty hook doesn't resolve the request a Claude Code background session is waiting on; the request stays pending. The row in the research-preview agent view reports what went wrong. For a `PermissionRequest` or `PreToolUse` hook that fails for some reason other than validation, it states that the hook failed. When the hook's output for that call can't be validated, the pending request's text is preceded by the hook event, the validation error, and the marker `hook output invalid:`.